**We run on Claude Platform on AWS. Do I list vault credentials with the same api.anthropic.com URL and bearer key?**

No. On Claude Platform on AWS, the beta List Credentials call goes to a regional `aws-external-anthropic` host and is signed with SigV4, using your AWS access key and secret:

```bash
curl https://aws-external-anthropic.$AWS_REGION.api.aws/v1/vaults/$VAULT_ID/credentials \
    -H 'anthropic-version: 2026-10-21' \
    -H 'anthropic-beta: managed-agents-2026-04-01' \
    --aws-sigv4 "aws:amz:$AWS_REGION:aws-external-anthropic" \
    --user "$AWS_ACCESS_KEY_ID:$AWS_SECRET_ACCESS_KEY" \
    -H "x-amz-security-token: $AWS_SESSION_TOKEN" \
    -H "anthropic-workspace-id: $ANTHROPIC_AWS_WORKSPACE_ID"
```

The region appears twice, once in the hostname and once in the `--aws-sigv4` value. Your session token goes in `x-amz-security-token`, and the workspace ID goes in `anthropic-workspace-id`. The path, version header and beta header match the Claude API call.